Memory organization guidance is built into the tool description that Claude receives with the Claude API memory tool, the client-side tool for files that persist under `/memories`. Since the description already says to keep the directory organized, your prompt can skip the subject. Reinforcement is for cases where cluttered files appear anyway, and wording like this can be used:

```text
Note: when editing your memory folder, always try to keep its content up-to-date, coherent and organized. You can rename or delete files that are no longer relevant. Do not create new files unless necessary.
```